**What's the most complete way to wipe Claude Tag data for a Slack workspace, and what survives it?**

Disconnect the workspace, which is Claude Tag's largest deletion control and is reserved for an Owner of the Claude organization. The `Disconnect` control is under `Connected workspaces` on the Slack page's `General` tab.

Disconnecting deletes the workspace's sessions and transcripts, memory, channel routines, published artifacts, scopes, and members' account links.

What Claude Tag created in your connected tools survives. Pages, tickets and pull requests live in those tools, and you have to clean them up there yourself.